Mei is building a fitness tracking app. Her database table has five whole-number columns for each food, and she wants a ready starting point for filling them from a label photo.

The Claude Cookbook's vision-with-tools recipe, written in Python for the Claude API with `claude-opus-5-5`, defines a custom tool that matches this layout. A custom tool is a named schema that Claude fills in when it calls the tool. This one is named `print_nutrition_info`, and its description reads "Extracts nutrition information from an image of a nutrition label". Its `input_schema` has five properties, each with `"type": "integer"`: `calories`, `total_fat`, `cholesterol`, `total_carbs` and `protein`. All five appear in the schema's `required` list:

```python
"required": ["calories", "total_fat", "cholesterol", "total_carbs", "protein"],
```

Mei can map those five names directly onto her columns.